**So if my QuickDesign video has three segments, the audio reference is required and not just a nice extra?**

Right, the QuickDesign UGC video pipeline treats `--reference-audio` as mandatory on multi-segment videos. Without it, Seedance 2.0 reference-to-video picks a different voice per call, and the cuts sound like 2-3 different people. The flag takes the audio extracted from Segment 1 and goes on every call for Segments 2..N:

```bash
quickdesign video generate \
  --provider seedance \
  --reference-image <segN-ref.png> \
  --reference-audio <seg1-audio.mp3> \
  --aspect-ratio 9:16 --duration <Ns> --resolution 1080p \
  --wait -o <segN.mp4> \
  -p '<@Image1 + action + dialogue + no-music + no-subs + 9:16>'
```

A single-segment video skips the audio extraction step.